On a market definition slide, a consultant notices that one box has more text than its neighbor and is tempted to shrink only that box's font so everything fits.

The pitch-deck skill in Anthropic's financial-services repository, part of the Pitch Agent plugin, rules that out. Boxes at the same hierarchy level, meaning boxes that play the same role on the slide, MUST use identical font sizes. It names the pairs: "Segments Included" matches "Segments Excluded", "Definition" matches "Scope Rationale", and left-column bullets match right-column bullets. All block labels match each other, and so do all section headers.

The same demand reaches inside a section, where bullets must match in symbol, size and indent. If the consultant's "Segments Excluded" box drops to a smaller size, "Segments Included" has to use that size too.